Amara writes a small script that prints her Claude Code sessions to a status bar, and she rarely bothers to name the interactive ones. After an update, entries like `my-app-3f` appeared in its output, and she also came across a transcript whose name had gained an `.orphaned-` suffix.

Both come from Claude Code v2.1.196. In that release, interactive sessions you never named began carrying a default name such as `my-app-3f` in session listings and in the JSON output of the command for agent view, the research-preview screen for managing sessions:

```bash
claude agents --json
```

The suffix is a safeguard. From v2.1.196, a transcript misread as empty on restart was renamed with an `.orphaned-` suffix instead of deleted, so Amara's file was kept.